**Q: If making things up comes from how generative AI works, do products do anything about it?**

Yes. Claude Academy's AI Capabilities and Limitations course names four kinds of product feature built for this purpose: citations, uncertainty signaling, constrained generation and generator-verifier loops (also called the generator-verifier pattern). Fabrication is a limitation of Next Token Prediction, the process of writing word by word based on what tends to follow what, and these features exist specifically to push that limitation further out. The course describes them as mitigations. Research mode in Claude is its example of a tool with citations enabled. Precise claims such as dates, statistics and quotes remain the area where fabrication concentrates and verification is warranted.